**Q: The Git MCP server started with plain `uv`, so I figured I could skip Docker for the GitHub one too. Can I?**

Not for the Claude Cookbook's GitHub example. That Claude Agent SDK example in Python requires Docker to be running, because the GitHub MCP (Model Context Protocol) server runs in a containerized environment for security and isolation.

To get set up, install Docker Desktop from docker.com and make sure it's running; its icon appears in your system tray. Then verify the install in a terminal:

```
docker --version
```

If Docker won't start, check that virtualization is enabled in your BIOS. Besides Docker, the example needs a GitHub Personal Access Token saved in the `.env` file as `GITHUB_TOKEN="<token>"`.